**Fallback list limits and billing in the refusal fallback middleware**

The fallback list of the Claude SDKs' client-side refusal fallback middleware (beta) names the models that retry a refused request. It has no maximum length, and an entry may name any model. Billing is where the choice matters. A model outside the permitted fallback models still answers the retry, but it does so at its normal price and brings no credit.